**Looking up one API key by its ID**

For programmatic key management, an organization can fetch information about one of its Claude API keys by sending `GET /v1/organizations/api_keys/{api_key_id}`, authenticated with an Admin API key. The secret value of the key is never part of the response. People who want to view or create their own keys go to the API keys page in the Claude Console instead. In the beta Organization API reference, this Admin API operation is called Retrieve API Key.